# Decision guide: which control applies to the Claude Science desktop app?

Controls for the Claude Science desktop app sit in several places, so the first step is matching the goal to the right one. The standalone app has closed (access ended December 16, 2026, or January 8, 2027 for Enterprise), and Claude Science is now in Claude; this guide covers the desktop app.

| Goal | Control |
| - | - |
| Govern connectors, skills, the sandbox network allowlist, SSH hosts, Modal, model endpoints, memory, or access to previously saved Claude Science work | Organization settings |
| Turn off telemetry, error reports, and feedback | Device configuration |
| Put the local data folder somewhere else | Device configuration |
| Run model inference in the United States | US-only inference |
| Keep datasets on your own infrastructure | Run Claude Science on a Linux server or virtual machine you control |
| See adoption and session metrics | Usage analytics |

Each choice has limits. Organization settings include nothing for web search, dictation, or telemetry, which is why telemetry appears under device configuration.

US-only inference is offered on usage-based Enterprise plans. It treats Claude Science requests the same way it treats requests from the organization's other Claude apps.

The Linux option places the app next to the data, but it has an exception: whatever Claude reads into the conversation still leaves the machine, because inference runs on Anthropic's service.

Usage analytics report numbers only and contain no conversation content.

Two goals have no row because the desktop app doesn't support them. Inference can't be routed through a third-party cloud platform or your own cloud tenancy, and Enterprise Frontier Safeguards aren't available.